**Design note: an activity log for built-in tool results (Python Agent SDK)**

This component writes one line per tool result in an application built on the Python Agent SDK. It branches on the tool name because the output shapes differ.

```python
def summarize(tool_name, result):
    if tool_name == "ListMcpResourcesTool":
        return ", ".join(f"{r['server']}:{r['name']}" for r in result)
    if tool_name == "ReadMcpResourceTool":
        return result.get("error") or f"{len(result['contents'])} item(s)"
    if tool_name == "TaskStop":
        return f"{result['task_type']} {result['task_id']}: {result['message']}"
    if tool_name == "ExitPlanMode":
        return "edited plan" if result.get("planWasEdited") else "plan"
```

*List shape.* For `ListMcpResourcesTool`, which lists MCP resources, `tool_use_result` is a `list` and not a dict. Entries hold `uri`, `name`, and the providing `server`, plus optional `mimeType` and `description`.

*Failed and binary reads.* `ReadMcpResourceTool` includes a top-level `error` when the server couldn't read the resource. Items in `contents` have `uri`, an optional `mimeType`, and `text`, which may be only a note about binary content. `blobSavedTo` gives a file path when Claude Code saved binary content to disk.

*Stopped tasks.* `TaskStop` reports a status `message`, the stopped task's `task_id` and `task_type`, and `command` (`str | None`), that task's command or description.

*Plans.* `ExitPlanMode` takes an optional `plan` to show the user for approval. It returns the presented `plan`, `isAgent` (True when a subagent made the call), `filePath` if the plan was saved to a file, and optionally `hasTaskTool`, which says whether the Agent tool is available in the current context. `planWasEdited` appears as True when the user changed the plan before approving it. `awaitingLeaderApproval` appears as True when a teammate sent the plan to the team lead, and the optional `requestId` identifies that approval request.